**`oversized_image` in the Claude API image block**

`"oversized_image": "error"`, set inside `transformations` on an image block, turns a silent resize into an error. An image that would otherwise be downscaled gets a 400 response, and that response names the size that fits. An image is oversized when it exceeds the model's limits: a 2576 px long edge or 4784 visual tokens for Claude 4.7 and later models, and 1568 px or 1568 visual tokens for other models. Add this JSON field to the image block:

```json
"transformations": {"oversized_image": "error"}
```